**Can I assemble my EKS cluster's OIDC issuer URL from its region and name?**

*I'm scripting Claude API federation setup and hoped to template the string.*

Look it up instead. Each EKS cluster has a unique OIDC issuer, and the URL ends in an ID, as in `https://oidc.eks.us-west-2.amazonaws.com/id/6FA42E7BFDE8549CB...`. Fetching it is the first step in configuring a cluster for Workload Identity Federation with projected service-account tokens, and the AWS CLI command fits into a script:

```bash
aws eks describe-cluster \
  --name <cluster-name> \
  --query "cluster.identity.oidc.issuer" \
  --output text
```

Register the printed URL with Anthropic as a federation issuer. It must exactly match the `iss` claim in the pod's token. If your script handles several clusters, run the command for each one and register one issuer for each cluster.